**Q: I came across something called tres-import-contacts in Anthropic's community plugins repo. What does it do?**

It loads contacts into TRES Finance from a spreadsheet. The tres-import-contacts skill belongs to the TRES Finance plugin for Claude Code, which is published in the anthropics/claude-plugins-community GitHub repository and covers blockchain accounting workflows, ledger management and transaction analysis. In TRES, a contact is an address book entry: a name attached to a blockchain address. You give the skill a CSV or XLSX file that maps addresses to names, and it imports those mappings into the TRES address book. Requests such as "import contacts", "bulk label addresses" or "import address book" are among the phrases meant to trigger it.